Some save errors in the Claude Console say very little: only that workspace settings failed to update, or that Anthropic can't check the bucket's setup. For an Enterprise Frontier Safeguards (beta) workspace using customer-owned Amazon S3 storage, the response is to verify your selections and save again, then reach your Anthropic account team should the error return. The selections to verify are the bucket under **Safety Case and Transcript storage** and the bucket under **Sealed Safety Data storage**; your bucket needs to be chosen in each.